# How to parse a result in an MCP 2026-07-28 client

A client for the Model Context Protocol (MCP), specification version 2026-07-28, decides how to read a successful response by looking at `resultType`. That string is one of the common fields of the `Result` interface, along with an optional `_meta` (type `ResultMetaObject`) and any number of additional keys typed as `unknown`.

**Step 1: supply the default.** Servers that implement 2026-07-28 MUST send `resultType`. Servers on earlier protocol versions do not include it, and for their results the client MUST act as if the value were `"complete"`.

**Step 2: handle `"complete"`.** The request succeeded and the result holds the final content, so the client can use it.

**Step 3: handle `"input_required"`.** The request needs more input. The result contains an `InputRequiredResult` object with instructions for the client. The client provides the input and then retries the original request.

**Step 4: keep a branch for other strings.** `ResultType` is declared as `"complete" | "input_required" | string`, so the type admits values beyond the two named ones.

The TypeScript sketch below follows these steps. The three handler functions belong to your own application.

```ts
function route(result: { resultType?: string; [key: string]: unknown }) {
  const type = result.resultType ?? "complete"; // absent on earlier protocol versions
  switch (type) {
    case "complete":
      return useFinalContent(result);
    case "input_required":
      return provideInputThenRetry(result);
    default:
      return handleOtherResultType(type, result);
  }
}
```

The parameter marks `resultType` as optional only because the function also accepts results from older servers. In the 2026-07-28 `Result` interface itself the field is required.